Someone who wants Claude to reach an organization's internal tools, enterprise apps and data can find a plugin aimed at that need in the Claude marketplace. The entry carries the tagline "Access all your internal tools, enterprise apps & data." and belongs to Natoma. Installation goes through the link labelled "Add to Claude" on the plugin's page, whose address is claude.com/marketplace/plugins/natoma.